**Q: I queued up several messages in the Claude Desktop Code tab in the wrong order. Do I have to retype them? Also, Steer never worked for me when the message had a screenshot attached.**

You don't need to retype anything, and the image limitation is old news. Claude Desktop v1.18286.0, released on 2026-07-02, changed both behaviors in the Code tab. It added drag-to-reorder for queued messages, so you could drag a waiting message to a different position in the queue. The same release made Steer work for messages that include images, which covers a message with a screenshot. If either still fails for you, confirm that your app is at v1.18286.0 or later.